**Q: Which outside tools does Anthropic's Marketing plugin hook into, and how do I see what's connected?**

The Marketing plugin works with ten MCP servers, the integrations that link it to outside tools: Slack, Canva, Figma, HubSpot, Amplitude, Notion, Ahrefs, Similarweb, Klaviyo and Supermetrics.

To check which tools are connected, look at the plugin's CONNECTORS.md file. The plugin's README, in the GitHub repository anthropics/knowledge-work-plugins, also points to that file for anyone who comes across unfamiliar placeholders.